**Calling Claude from Rust: will the claude-api skill help at all?**

*Rust service. Useless for me?*

It still helps. Rust, Swift and C++ are unsupported languages for the `claude-api` skill, the Agent Skill that gives Claude up-to-date reference material for building on the Claude API. For a project in any of those three, the skill provides cURL/raw HTTP examples in place of language-specific SDK documentation. Those examples show the requests at the HTTP level. The languages the skill does cover are Python, TypeScript, C#, Go, Java, PHP, Ruby and cURL.